**What to send an applicant, and when**

A museum's IT lead emails the vendor of its audio-guide scripting tool: "We're meant to apply to Anthropic ourselves. What do you need to give us?" The vendor has already created the museum's user profile, the record that Anthropic approves, with `access_type` set to `application`.

For a customer applying directly for Enterprise Frontier Safeguards (EFS) on Claude Platform, the vendor supplies up to two things. It first sends the "Apply from a vendor's link" instructions. Then, when the museum is ready, it creates an enrollment link for the user profile.

The second item has an exception. If the museum says that it already linked the user profile for its internal use, the vendor doesn't create the enrollment link. A vendor with a non-promptable offering checks which customers it can serve with EFS before sending any links.